**Neutral value of the comparative metric**

The neutral value is what the baseline's own rows carry for the comparative metric in a pairwise eval of a Claude app, where a judge picks the better of two outputs. For a win metric, an example is:

```
win = 0.5
```

Writing this value is necessary because the baseline is the reference variant, and the eval report breaks if a primary metric is missing on that variant.